**My headless run logged "Agent aborted: auto mode classifier request refused by the safety safeguard in headless mode". Did the subagent die?**

No, the subagent keeps going; only that action failed. This error can occur in a non-interactive Claude Code `-p` run with `permissions.denyInsteadOfPrompting` off, when a background subagent requests an action and a separate API safety check blocks auto mode's classifier request because of earlier conversation content. The action's error result then contains:

```text
Agent aborted: auto mode classifier request refused by the safety safeguard in headless mode
```

In every other place, including interactive sessions and the main conversation of a `-p` run, Claude Code returns the ordinary denial to Claude instead.